Reviewing a junior colleague's MCP server, a senior engineer finds every failure treated identically, an HTTP client that is never cleaned up, imports in random order and a base URL stored in a lowercase variable. He wants a written convention to point to.

The Python best practices in Anthropic's mcp-builder skill cover all four. Error handling should use specific exception types, such as `httpx.HTTPStatusError`, and not generic `Exception`. Resources that need cleanup should use `async with`. Imports should be grouped as standard library, third-party and local. Module-level constants should be in UPPER_CASE.

Separate lines from the guide's example server show two of these conventions:

```python
API_BASE_URL = "https://api.example.com/v1"
```

```python
async with httpx.AsyncClient() as client:
```

The same example has an error helper, `_handle_api_error`, that checks for `httpx.HTTPStatusError` and `httpx.TimeoutException` and returns different messages for them.